**Q: Fewer tools is better, so why not one `rooms` tool on my MCP server that both searches and books?**

Keep reading data and changing data in separate tools, because people approve tools one tool at a time. In chat, Claude in Manual mode asks the person to confirm before it uses a tool, and the person can choose to always allow one.

With `find_available_rooms` and `book_room` as two tools, a person can always allow the read-only search and still confirm each booking. A combined tool removes that option: always allowing searches would allow bookings too, and the only way to keep a check on bookings would be to confirm every search as well. Finding a room and booking it are two tasks, so they get two tools.